The 100,000-token threshold on Claude Haiku 5.5 decides which of two price sets a Claude API request pays. Prompts at or under 100,000 tokens are billed $0.10 USD per million input tokens and $0.50 USD per million output tokens. Longer prompts are billed at long-prompt prices, which are $0.50 USD per million input tokens and $2.50 USD per million output tokens. Both rates are five times the lower ones.